**Troubleshooting: a script submits a PDF batch to Claude and then looks for answers too early**

**Symptom.** A Python script sends two questions about one manual to the Message Batches API, the Claude API feature for submitting many requests together. It prints the return value and exits, and the developer never sees Claude's replies.

```python
import base64
import anthropic

with open("manual.pdf", "rb") as f:
    pdf_data = base64.standard_b64encode(f.read()).decode("utf-8")

document = {
    "type": "document",
    "source": {"type": "base64", "media_type": "application/pdf", "data": pdf_data},
}

questions = {
    "my-first-request": "List every table in this document.",
    "my-second-request": "Extract 5 key insights from this document.",
}

client = anthropic.Anthropic()
message_batch = client.messages.batches.create(
    requests=[
        {
            "custom_id": custom_id,
            "params": {
                "model": "claude-opus-5-6",
                "max_tokens": 1024,
                "messages": [
                    {
                        "role": "user",
                        "content": [document, {"type": "text", "text": question}],
                    }
                ],
            },
        }
        for custom_id, question in questions.items()
    ]
)
print(message_batch)
```

**Cause.** Batches run asynchronously. Creating a batch and retrieving its results are separate steps, and this script performs only the first.

**What to rule out.** The request shape is correct. The Python SDK method is `client.messages.batches.create`, and each item in `requests` pairs a `custom_id` with a `params` object that contains `model`, `max_tokens` and `messages`. Repeating the manual is also fine: a single batch call can put different questions to the same PDF. The file is encoded once, the identical base64 `document` block appears in both requests, and only the `custom_id` and the prompt differ between them.

**Fix.** Keep the submission code as it is and add a later stage. That stage checks how far the batch has progressed, waits until processing ends, and then retrieves the results for both questions.